# How to send an agent identity token to an MCP server

A self-hosted Claude Managed Agents server can sign a short-lived JSON Web Token (JWT) that names an agent and attach it to that agent's MCP calls. These steps assume that the issuer and signing key are set up and that the receiving MCP server or gateway already accepts the agent's tokens. If it doesn't yet, the agent's calls can fail.

**1. Decide whether you trust the operator.** Anyone who holds a token can act as the agent at the token's audience, the receiver that it was issued for, until the token expires. Send tokens only to MCP servers run by an operator you trust. In the server's `agent_identity` settings, the `urls` under each audience limit where a token can be sent.

**2. Add `auth` to the agent's MCP server entry.**

```yaml
mcp_servers:
  - type: url
    name: tickets
    url: https://mcp-gateway.example.com/tickets
    auth:
      type: agent_token
      audience: https://mcp-gateway.example.com
```

Your server now signs a fresh token for every tool listing and every tool call. The token travels as `Authorization: Bearer <token>`, taking the place of a vault credential.

**3. If you work through an SDK, pass the field yourself.** The SDK has no `auth` field for this entry. Add it as an extra field on the entry, or send the request as plain JSON. The Python, TypeScript, Go, Java, PHP and Ruby SDK pages show how extra fields work. Where one shows them only at the top level of a request, send the entire `mcp_servers` list as the extra field, with `auth` inside the entry.

**4. Turn tokens off when the agent no longer needs them.** Remove the entry from the agent, or archive the agent. Tokens that have already gone out keep working until their `exp` time, which is at most 5 minutes by default.